**Telling 400 errors apart when retrieving a skill version**

An HTTP 400 status on `GET /v1/skills/{skill_id}/versions/{version}` can stand for more than one failure, so a client reads `error.details.error_code` in the response body to see which code was returned. Error handling should also allow for the general HTTP errors that any Claude API method can produce. For this beta Skills API endpoint, Get Skill Version, the two named codes with status 400 are `organization_on_hold` and `claude_code_key_creator_not_member`.